lemlist has a listing in the Claude marketplace on claude.com. The entry carries the tagline "AI agents find signals, enrich leads, enable outreach" and offers an "Add to Claude" option, which opens in a new tab. The listing's address is https://claude.com/marketplace/plugins/lemlist, placing it among the marketplace's plugins.